An organization that merely enables a plugin no longer triggered the managed settings approval dialog in Claude Code as of version 2.1.335, released December 3, 2026. That release also gave users a way to tell which plugins their organization requires: the JSON listing produced by `claude plugin list --json` gained `requiredByOrganization` for those plugins.